A small legal team at a software reseller handles paper in both directions: customer agreements when selling, vendor contracts when buying. They missed a cancellation deadline last quarter, and the sales director complains that their review memos are unreadable.

The Commercial Legal plugin for Claude Cowork is built for this mix of work. It is one of twelve practice-area plugins for legal teams. It reviews vendor agreements, NDAs and SaaS subscriptions against either a sales-side or a purchasing-side playbook, meaning the team's written contract standards. It also tracks renewals and cancel-by deadlines before they are missed, routes escalations to the right approver, and translates reviews into summaries written for business stakeholders.

The team can add the plugin and customize its skills with their own practices. Where an admin manages plugins and it isn't available yet, a plain contract review prompt still works.